**The Corporate Legal plugin**

Corporate Legal is a plugin for Claude Cowork and one of twelve practice-area plugins for legal teams. It covers four kinds of work. It runs M&A diligence at scale with cited tabular review, it builds disclosure schedules and closing checklists, it drafts board consents and minutes in house format, and it tracks entity compliance deadlines across jurisdictions.